The per-sign-in values of Sign in with Claude (Claude Platform, beta) are three: `state`, `nonce` and a Proof Key for Code Exchange (PKCE) code verifier. The back end generates new random ones for each sign-in and keeps them with the user's browser session. Each is used at a later point: `state` is checked on the callback in Step 2, the verifier is sent with the code in Step 3, and `nonce` is checked in Step 4, where the ID token is validated.